A developer who wants to steer several local Claude Code sessions from a phone or browser at the same time meets a limit in interactive mode: one Claude Code instance carries only one remote session at any moment. Remote Control, the feature that exposes a local session to claude.ai/code and the Claude app, lifts that limit in server mode. Running `claude remote-control` starts one process that can hold multiple concurrent sessions.